Remote Control sessions are Claude Code sessions that run on your local machine and that you operate from claude.ai/code or the Claude mobile app. For a session you started yourself, the app offers four permission modes: Manual, Accept edits, Plan, and Auto. You can't select Bypass permissions from the app. Auto works only if the session meets the auto mode availability requirements.